**GitHub integration: chats and projects**

Claude's GitHub integration offers two destinations for repository content. The first is a single conversation. The second is a project, which in Claude means a workspace where a set of chats share the same background documents. Pick the destination according to where you want the content available: a repository goes into a conversation, while chosen files and folders go into a project. Only private projects, those not shared with other people, accept repository content.